# Choosing `cacheScope` and `ttlMs` for an MCP `tools/list` result

A server written against the Model Context Protocol (MCP) 2026-07-28 schema returns its tools in a `ListToolsResult`, and that result states who may cache it and for how long. This guide covers both choices.

## Who may reuse the cached list?

`cacheScope` gives the intended scope of the cached response. It accepts `"public"` or `"private"`, and the pair parallels HTTP `Cache-Control: public` and `Cache-Control: private`.

- **Choose `"public"` when the response has no user-specific data.** Any client or intermediary, such as a shared gateway or a caching proxy, MAY then store the response and serve it across authorization contexts.
- **Choose `"private"` when the response does contain user-specific data.** Caching and reuse are still permitted (MAY), but only inside the same authorization context. Caches MUST NOT be shared from one authorization context to another, so a request made with a different access token requires a different cache.

## How long does the list stay fresh?

`ttlMs` is a number of milliseconds, and it has two cases.

- **Send `0` to mark the list as stale on arrival.** The response SHOULD be considered immediately stale, and the client MAY fetch it again each time it needs the result.
- **Send a positive number to give the list a lifetime.** The client SHOULD treat the result as fresh for that many milliseconds, counted from the moment it received the response.

For example, a server whose tool list differs by access token could return `"ttlMs": 300000` with `"cacheScope": "private"`, which means five minutes of freshness within one authorization context.